One tenth of the base input price is a fair approximation of a Claude prompt cache read on many models, but applied to every model it overstates some bills. Reading cached tokens costs half that share, 0.05×, on Claude Sonnet 5.5 and Claude Sonnet 5.6 ($0.10 per million tokens) and on Claude Opus 5.5 and Claude Opus 5.6 ($0.20). The share drops to 0.025× on Claude Fable 5.1 and Claude Mythos 5.1 ($0.25 per million tokens) and on Claude Fable 5.2 and Claude Mythos 5.2 ($0.20). The cache read rate is set per model.